**Q: What did Claude Code 2.1.191 change for MCP servers on flaky networks or machines with no browser?**

Claude Code 2.1.191 made three relevant improvements. First, capability discovery, meaning the `tools/list`, `prompts/list` and `resources/list` requests, now retries transient network errors with short backoff. Second, in MCP OAuth, discovery and token requests now retry once after transient network errors. Third, headless environments skip the browser popup during OAuth and go straight to the paste-the-URL prompt.

The two retry behaviors differ: capability discovery retries with short backoff, while the OAuth discovery and token requests get a single retry. Both apply to transient network errors.